`--capabilities CAPABILITY_NAMED_IAM` is one part of the AWS CLI command that deploys the Enterprise Frontier Safeguards (EFS) storage stack. The lines below form a single command and are joined before running:

```
aws cloudformation deploy --stack-name anthropic-storage-<RoleDigest value>
  --region us-east-1 --template-file <this file>
  --capabilities CAPABILITY_NAMED_IAM
  --parameter-overrides OrganizationId=... BucketName=... RoleDigest=...
```

`RoleDigest` is the 20-character value behind the stack's role names, and `<this file>` is the template from the Claude Console. Append `UserProfileId=<user profile ID>` when the bucket is for one customer of a company. Replace us-east-1 if the Console shows another region, because a bucket outside the region entered there fails "Test setup".